**A short glossary for the Claude for commerce plugin**

*Claude for commerce.* An open-source blueprint of two agents on Claude: a shopping agent that customers use in an app, and a merchant agent for whoever runs the store. It is reference code meant for forking, with no hosted service or product support behind it.

*The plugin.* A Claude Code plugin shipped with the blueprint. When it builds an agent for your systems, it reads the cloned repository and treats that code as the reference. Its contents are four commands and six skills.

*`/scaffold-commerce-agent`.* The starting command when no agent exists yet. It interviews you about your stack, then repeats the plan to you. After that it generates a shopping agent, a merchant agent, or the pair, on top of the reference packages.

*`/add-commerce-flow`.* One of two commands aimed at an agent that is already there. Each run grows the agent by a single flow.

*`/review-commerce-agent`.* The other command for an existing agent. It maps what you run today, sets that map against the reference, and converts only the parts you select.

*`/author-commerce-evals`.* The fourth command, which builds an eval suite for the agent.

*Plugin skills.* Six bodies of guidance that load whenever a Claude Code conversation matches their subject. The subjects are:

1. the architecture
2. prompt caching
3. UI as tools
4. trust and safety
5. evals
6. merchant operations

These six assist the developer inside Claude Code. They are separate from the five skills that each commerce agent carries for its own conversations with shoppers or store operators.